**The reach of an `always_ask` update on new sessions**

An `always_ask` update makes an agent's tool calls wait for approval, but in Claude Managed Agents on Amazon Bedrock (beta) two kinds of new session stay outside it. The first names an older version of the agent. The second overrides the agent's tools with its own. After updating the agent, review the code or process that starts sessions and look for either pattern.